A single granular scope, `billing:read:download_invoice_file:master`, covers invoice file downloads in Zoom Billing for both versions of the endpoint. The original, Download an invoice file, and its counterpart, Download an invoice file (v2), are each mapped to that master-only scope. The shared mapping is shown in `granular-scopes.md`, the file in the Zoom plugin's OAuth skill (anthropics/knowledge-work-plugins, `partner-built/zoom-plugin`) that pairs Zoom API endpoints with their scopes.